**Rewriting, adding or removing a notebook cell in Claude Code**

Each kind of change to a Jupyter notebook cell corresponds to one mode of Claude Code's NotebookEdit tool. Overwriting what a cell contains is `replace`, which applies when no other mode is chosen. Getting rid of a cell is `delete`. Placing a new cell after an existing one is `insert`, and that mode needs a `cell_type` of either `code` or `markdown`. To put a cell at the very top of the notebook, Claude uses `insert` and leaves out `cell_id`, the value that normally identifies the target.